**Q: Odd one: on a streamed reply that switched models mid-way, the fallback model's input tokens seem to include text my user never typed. Where does that come from?**

From the first model. Server-side fallback on the Claude API (beta, header `server-side-fallback-2026-07-01`) retries a refused request on another model, and in a stream, the text that the first model already wrote is counted twice. It appears once in the first model's output tokens and a second time in the fallback model's input tokens. You can see both sides in `usage.iterations`, the per-attempt record. Each attempt is billed at its own model's prices, so that text is priced as output for the model that declined partway through and as input for the one that took over.